# Test plan for a Python function that pushes authorization requests to Claude

This plan covers the function below, which starts Sign in with Claude through a pushed authorization request (PAR), meaning the back end sends the sign-in values directly to `auth.claude.com`. No SDK covers that host, so the function uses httpx and authlib. The feature is a Beta Service whose endpoints and parameters can change, and it might not be suitable for production use.

```python
def push_authorization_request() -> dict:
    state = secrets.token_urlsafe(32)
    nonce = secrets.token_urlsafe(32)
    code_verifier = secrets.token_urlsafe(64)
    code_challenge = create_s256_code_challenge(code_verifier)

    response = httpx.post(
        f"{AUTH}/v1/oauth/par",
        json={
            "response_type": "code",
            "client_id": CLIENT_ID,
            "redirect_uri": REDIRECT_URI,
            "scope": "openid email",
            "state": state,
            "nonce": nonce,
            "code_challenge": code_challenge,
            "code_challenge_method": "S256",
            "client_assertion_type": JWT_BEARER,
            "client_assertion": client_assertion(),
        },
    )
    response.raise_for_status()

    return {
        "state": state,
        "nonce": nonce,
        "code_verifier": code_verifier,
        "request_uri": response.json()["request_uri"],
    }
```

`AUTH` is `https://auth.claude.com`, `JWT_BEARER` holds the assertion type, and `client_assertion()` returns the JWT from your identity provider. Mock the HTTP call and assert the following.

1. **Target.** The call is a `POST` to `https://auth.claude.com/v1/oauth/par` with a JSON body.
2. **Constants.** `response_type` is `code`, `code_challenge_method` is `S256`, and `scope` is `openid email`.
3. **Verifier.** The code verifier appears nowhere in the body. The body's `code_challenge` equals `create_s256_code_challenge` applied to the returned verifier, which the session keeps for the code exchange.
4. **Success.** Reply with HTTP 201 and `{"request_uri": "urn:ietf:params:oauth:request_uri:EXAMPLE", "expires_in": 600}`. The function returns that URN, which is valid for 600 seconds, along with `state`, `nonce` and `code_verifier`.
5. **Failure.** Reply with an error status. `raise_for_status()` raises, and the click handler issues no redirect.
6. **Fresh values.** Simulate two clicks. The handler calls the function once per click and stores each result in the user's session, and the two results have different `state`, `nonce` and verifier values.